**Code review: a home-made spending limit for a Claude Managed Agents session**

The change under review tries to cap spending on a Claude Managed Agents session. A background loop reads the session object's `usage` field on a timer and, when the cost passes a threshold, sends a `user.interrupt` event through `POST /v1/sessions/{id}/events` to stop the agent.

**Comment 1: replace the loop with a budget.** A session budget is a spending cap that the platform enforces itself. Its gate runs before each model request, checking whether consumed list cost has reached the cap and pausing the thread if so. A polling loop looks only on its own schedule, and model requests can start between two checks. Create the session with a budget and delete the interrupt logic. At the cap, the session goes idle with `stop_reason: budget_reached` instead of terminating.

**Comment 2: the cost calculation uses the wrong figure.** The loop's helper adds up `list_cost` from every thread's `usage`. Those values won't total the session's cost: session running time is included only in the session figure, and every figure is rounded separately. Wherever we display spend, use the session's own number, which is authoritative.

**Comment 3: drop the follow-up fetch.** The change retrieves the session again after it stops, to log the final cost. Our service already reads the session stream, where `session.usage` always arrives immediately before the `session.status_idle` event for a budget pause. That event carries cumulative token totals, `list_cost` as `{amount, currency}` rounded to the nearest cent, `active_seconds`, `server_tool_use` counts and an echo of the `budget`. Log from there.

**Comment 4: branch on `stop_reason`.** An idle session isn't necessarily finished. The `stop_reason` field on `session.status_idle` explains why it stopped and what we must do next, so handle `budget_reached` and `requires_action` separately.